An agency account lead, Priya, has two clients in different positions. One has emailed her a file exported from its tag setup. The other wants its running setup examined directly, and asks whether anything could be altered without a person agreeing first.

Google Tag Manager Skills by PaidSync.ai, a plugin in the Claude marketplace, has a route for each. It can work from a Google Tag Manager container export, which suits the first client's file. It can also work live through the PaidSync connector that comes bundled with the plugin and connects to mcp.paidsync.ai, which suits the second client.

On the question of changes, PaidSync's listing states that the skills ask for the user's approval before any change. Priya can pass that along to her client as PaidSync's own description of how the plugin works.